Entries in `api_keys`, within the effective organization settings response of Anthropic's Compliance API, carry eight fields of metadata about a Compliance Access Key and never its secret value:

```json
{
  "type": "compliance_api_key",
  "id": "apikey_01Hx7k2mP9nQ4rS6tU8vW0xY",
  "name": "Compliance Export Key",
  "scopes": ["read:compliance_activities", "read:compliance_org_data"],
  "is_active": true,
  "created_at": "2026-03-14T09:30:00Z",
  "created_by_id": "user_01Jz3a4bC5dE6fG7hI8jK9lM",
  "expires_at": null
}
```

`created_by_id` holds the ID of the user who created the key. It can also be `null`, so code reading it should allow for that.